**MCP skills are off in our organization. What about a developer who uses Claude Code on a company laptop with a personal account or an API key?**

Your organization's defaults don't apply to sign-ins with a personal plan, an API key, or a long-lived token. To turn off skills from MCP servers on devices you manage, set both of these keys to `true` in a managed settings file or MDM policy:

- `disableDirectMcpSkills` turns off skills from servers other than connectors.
- `disableClaudeAiConnectors` turns off the claude.ai connectors that Claude Code fetches, including their skills and their tools.

The second key removes connector tools too, not only skills. Turning skills off doesn't stop normal resource reads from MCP servers, which are still allowed.